**Surely if I turn the reasoning down on a newer model, it'll fall behind the older one running at a higher setting?**

That isn't what three teams saw in their own tests. According to Anthropic's article "How to evaluate new models," Optiver, Deloitte, and Factory each found that a new model at a lower effort setting matched or beat an earlier model at a higher effort setting. Effort is the setting that determines how much a model reasons, checks, and explores before it answers. At Optiver, for example, Claude Opus 5.5 at medium effort scored 75.7% on the firm's trading intern exam, against 75.0% for Claude Opus 5 at extra-high. The article's advice is to re-test every effort level when a new model lands.